A data analyst at a plant has five export files and two live system connections. Several exports look alike, and he is tempted to lump them together when their time zones are documented.

The `onboarding` skill of the Claude for Manufacturing plugin forbids this. Its time configuration report contains a Source clocks table with one row per source, and each row has its own timezone and zone-aware flag. Every export file is its own row: MES production, MES downtime, historian, quality and planning. Every live connector is its own row too, such as the ERP or a CMMS (maintenance system) connector. The template is in `reference/config-profile.md`.

The skill tells Claude never to merge sources into a shared "date-only" row, because a source that lacks its own row is one whose clock nobody checked. His table would have seven rows.